**Q: I already put a site together with a different AI tool. I assume the Wix connector for Claude only handles sites it generates from scratch, so it's no use to me. Right?**

No, that assumption is mistaken. The Wix connector's listing in the Claude marketplace describes two ways to start. One is to create a professional website from a prompt. The other fits your case: you bring a site that you built with code or with another AI tool, and you publish it with what the listing calls "reliable hosting" and your own domain. A hand-coded site and a site made by another AI tool both qualify under that description.